**Finding out which tools are slow**

Kofi's agent prepares weekly sales reports, and some runs drag. He started a stopwatch in his own code to time each tool call, and he also wants to save what every tool returned. The `PostToolUse` hook event in the TypeScript Agent SDK covers both needs. A hook is a callback tied to an agent event, and here it receives a `PostToolUseHookInput`:

```typescript
type PostToolUseHookInput = BaseHookInput & {
  hook_event_name: "PostToolUse";
  tool_name: string;
  tool_input: unknown;
  tool_response: unknown;
  tool_use_id: string;
  duration_ms?: number;
  mcp_server?: McpServerProvenance;
};
```

He saves `tool_response`, which is typed `unknown` and needs a shape check before he reads its properties. For timing, he logs `duration_ms` beside `tool_name`, allowing for the number to be missing because it is optional. `mcp_server` is present when the tool comes from an MCP server and requires Agent SDK v0.3.274 or later.